Kenji, an operations analyst, has just finished saying a long request to Claude in desktop Excel, and the input still seems to be listening. He wants to know how to end it, and whether ending it sends the request. Dictation in Claude for M365, which turns speech into prompt text, gives him two ways to finish. Clicking the microphone icon a second time stops listening. Pressing Enter stops listening and sends the prompt in a single step. When Kenji wants to reread a request full of cell ranges first, he clicks the microphone. For a quick question, he presses Enter. Both options work the same in Claude for PowerPoint, Word, and Outlook. Dictation itself needs a desktop Office application and an organization that uses direct Claude authentication.